Before moving Claude traffic from the Messages API to the Message Batches API, note that batch content gets no record of views by Anthropic personnel from Access Transparency. The same is true of the Files API and of Anthropic-hosted stateful applications. The common cause is that Access Transparency leaves out anything zero data retention (ZDR) does not cover. Anthropic's data retention guide has a feature eligibility table showing which APIs and features are ZDR eligible.